On size and modality, Claude Fable 5.1 is specified as follows. Its context window holds 1M tokens. Its maximum output is 128K tokens, a figure that is the limit on the synchronous Messages API. For input it takes text and images, and what it returns is text. An image can therefore go into a request to Claude Fable 5.1, but its output is text rather than images.